Reviewing how key-event rates are calculated in Google Analytics 4, without overclaiming conversion rates, is the role of one skill in the Claude plugin GA4 Skills by Automations.app. Its review extends to named key-event metrics, repeat events, denominators and compatible funnel/conversion reporting. The skill's name is `ga4-key-event-rate-contract`.